**A tool policy entry that used to disappear**

Mei administers Claude Desktop for a university lab with a third-party (3P) deployment. She wrote policy entries for a handful of Claude Code's own tools, and two of them had no effect even though the names were spelled correctly.

The setting involved is `builtinToolPolicy`, which holds entries for built-in tools by name. Before v3.1623.0, an entry for a tool such as `CronCreate` or `LSP` was dropped. Claude Desktop v3.1623.0 (2026-10-20) changed `builtinToolPolicy` to accept every built-in tool name that Claude Code publishes.

Mei's fix is to move the lab's computers to v3.1623.0 or later and keep her entries under the published tool names. Entries for `CronCreate` and `LSP` are no longer dropped on those versions.